**Response validation in the orchestrator-workers recipe**

Response validation is the error handling step in the Python implementation of the Claude Cookbook orchestrator-workers recipe, published December 19, 2024. It checks that each worker, an LLM completing one delegated subtask, returned a non-empty response. An empty output is caught and handled: the code prints a warning and substitutes an error message for the missing content.

```python
if not worker_content or not worker_content.strip():
    worker_content = f"[Error: Worker '{task_info['type']}' failed to generate content]"
```